While tidying unused resources in the Console, an intern named Fiona deleted the store holding her team's Sentry credential, and the morning report stopped. The team runs the Sentry triage quickstart from `anthropics/claude-quickstarts`.

When `runs.py` shows `vault_not_found_error` or `vault_archived_error`, the vault was deleted or archived while the Managed Agents deployment still referenced it. Recovery takes three commands:

```bash
ant apply --force --yes vaults
./agents/setup.sh
ant beta:deployments unpause --deployment-id $CLAUDE_DEPLOYMENT_ID
```

The first creates a replacement vault. The second adds the credential to it and points the deployment's `vault_ids` at it. The third is needed because the failure paused the deployment.

`ant apply` prints `refusing to apply` when a resource in `claude-lock.json` was changed, archived or deleted in the Console. Its plan says which resource and why, and `--force` overwrites the edit or creates a replacement.